An admin who tries to turn on the Compliance API for a Claude Console organization may hit a page-not-found error, or may find no **Compliance API** section at all. Either symptom has the same meaning: self-service enablement is unavailable because the organization is not eligible for it. Both symptoms show up on the Compliance page of Claude Console, whose address is `platform.claude.com/data-controls/compliance`.